**Review comments on a rollout plan for Enterprise Frontier Safeguards**

The plan under review rolls out Enterprise Frontier Safeguards (EFS), a beta feature configured in the Claude Console, on Claude Platform. Four lines need changes.

> "Any team member with Console access accepts the terms."

Assign this to an Organization Admin. That role is required for setup, and an Organization Admin accepts the terms on behalf of the organization. Check first whether the Anthropic account team has already granted access, in which case the step can be dropped.

> "Accepting the terms only unlocks EFS."

Add that acceptance also enables an Organization Admin to turn off Anthropic Human Review. That setting matters for the next comment.

> "Access Transparency affects only the workspaces where we turn on EFS."

Access Transparency, the record of Anthropic personnel access to the data it covers, does turn on one workspace at a time, but it has more triggers than the plan lists:

| Platform | Workspace actions that turn it on |
| --- | --- |
| Claude Platform, or Claude Models on Google Cloud (Anthropic managed) | Turning on EFS, attaching a customer-managed key, or turning off Anthropic Human Review |
| Claude Platform on AWS | Turning on EFS or attaching a customer-managed key |

On Claude Platform, a workspace without EFS therefore gets Access Transparency when an admin attaches a customer-managed key or turns off Anthropic Human Review for it. It can't be turned off afterward.

> "If we later offer EFS to customers, this table applies everywhere."

Different Access Transparency rules apply when a company offers EFS to its customers. They are confined to the organization carrying the customers' traffic.